Each caption task in the Zoom Windows Meeting SDK maps to a method. Setting the event listener uses `SetEvent(IClosedCaptionControllerEvent*)`, and enabling captions uses `EnableCaptions(bool)`. Live transcription begins with `StartLiveTranscription()`. The meeting's spoken language is set with `SetMeetingSpokenLanguage(int)` and the translation language with `SetTranslationLanguage(int)`. A closed caption is sent with `SendClosedCaption(const zchar_t*)`. The Zoom plugin's Windows captions guide, in Anthropic's knowledge-work-plugins repository, lists all six of these as methods of `IClosedCaptionController`.